Mei's week carrying the pager ends on Monday, and her colleague Daniel takes over knowing little of what is still unfinished. The `oncall-handoff` skill of the claude-tag-oncall plugin for @Claude in Slack runs at rotation change, either on a schedule or when asked. It posts the summary directly as the report, with every number linked to its source. Mei, the outgoing oncall, can correct the report in place. Claude walks Daniel, the incoming oncall, through the open items, and when he confirms, it notes the acknowledgement at the top. An unattended run is laid out a little differently: the report leads with a run-summary block and a per-day chart.